Fifty results is the threshold at which a Common Room prospecting search counts as large. From 50 upward, Claude is instructed to report how many matches it found before anything else and to propose narrowing them, for example by size or by tech stack. This count-first step belongs to the iterative refinement advice in the Prospector usage guide of the Common Room plugin, a partner-built plugin in the GitHub repository anthropics/knowledge-work-plugins.